**Q: "Keep up with regulation" is vague. What does the compliance-check skill in Anthropic's Legal Productivity Plugin say to watch?**

A: Five areas appear in the compliance-check skill's monitoring list. Regulatory guidance covers new or updated guidance from supervisory authorities such as the ICO, CNIL, FTC and state AGs. Enforcement actions are fines, orders and settlements that signal regulatory priorities. Legislative changes include new privacy laws, amendments to existing laws and implementing regulations. Industry standards means updates to ISO 27001, SOC 2, NIST frameworks and sector-specific requirements. Cross-border transfer developments covers adequacy decisions, data localization requirements and updates to SCCs, one of the transfer mechanisms the skill names.